`$client->organization` is the PHP SDK's accessor for the Claude Enterprise Plugins API, and each SDK language has an equivalent. C# and Go use `client.Organization`, Java and Rust call `client.organization()`, and Python follows the general form `client.organization`. The `ant` CLI groups the same endpoints under `ant organization`. In Anthropic's examples the Enterprise Admin API key comes from the `ANTHROPIC_API_KEY` environment variable, so this Python code passes no key:

```python
client = anthropic.Anthropic()

plugins = client.organization.plugins.list(owner_type="organization", limit=20)
```